Moving an agent between Microsoft Foundry (hosted on Anthropic) and either the Google managed or Anthropic managed form of Claude Models on Google Cloud leaves unchanged which models accept an advisory token allowance. All three support Claude Haiku 5.5; Claude Sonnet 5.5 and Claude Sonnet 5.6; Claude Opus 4.7, Claude Opus 4.8, Claude Opus 5, Claude Opus 5.5 and Claude Opus 5.6; Claude Mythos 5, Claude Mythos 5.1 and Claude Mythos 5.2; and Claude Fable 5, Claude Fable 5.1 and Claude Fable 5.2. The allowance is a task budget, in beta on the Messages API.